**Q: What billing-related things landed in version 2.10.0 of Anthropic's Python SDK? I'm reviewing our error handling.**

Version 2.10.0 of the Anthropic Python SDK, released on 2026-11-17, added one request parameter and several error codes related to billing. The parameter is `billing_policy`, and its support was added as beta. On the error side, the release added `contract_spend_limit_reached` to messages, added the `user_profile_billing_not_authorized` error code, and added error codes for linked billing refusals. For your review, `APIStatusError` has carried an `error_code` attribute since version 2.5.0 (2026-11-04), alongside `details` and `api_message`.